# How to turn off a project plugin for yourself alone in Claude Code

Suppose a plugin named `formatter` is enabled at project scope, and you want it off for you only, without uninstalling it. The shell command for turning a Claude Code plugin off while keeping it installed is `claude plugin disable`. Its scope, the settings file it writes to, decides who is affected.

**Step 1. Don't rely on auto-detection.** With no `--scope`, `claude plugin disable` and `claude plugin enable` check local, project, and user settings in that order and act on the first scope that mentions the plugin. If only the project settings mention `formatter`, then `claude plugin disable formatter` writes at project scope and reports `Successfully disabled plugin: formatter (scope: project)`, minus `Successfully` in a terminal.

**Step 2. Pass the local scope explicitly.**

```bash
claude plugin disable formatter --scope local
```

The plugin isn't declared at local scope, but local takes precedence over project, where it is declared. In that situation Claude Code writes an override at the scope you passed, and the project-enabled plugin is off for you alone. `claude plugin enable` writes overrides by the same rule.

**Step 3. Know which scopes won't work.** `-s, --scope` accepts `user`, `project`, or `local`, but an override is written only at a scope that takes precedence over the declaring one. Any other scope where the plugin isn't declared makes the command fail. Running `claude plugin enable formatter --scope user` for a project-installed plugin produces:

```text
Plugin "formatter" is installed at project scope, not user. Use --scope project or omit --scope to auto-detect.
```

The message carries both fixes: name the declaring scope, or drop the flag.